**Briefing: upgrading `@zoom/rivet`**

**Background.** Zoom Rivet integrations run server-side on Node.js through the `@zoom/rivet` package. Guidance on upgrading it appears in `skills/rivet-sdk/RUNBOOK.md`, the Rivet SDK 5-Minute Preflight Runbook, which ships in the partner-built Zoom plugin of Anthropic's `anthropics/knowledge-work-plugins` repository. The file is a checklist for use ahead of deep debugging. It is recommended as an operational convention and is not a required skill file; that skill is entered through `SKILL.md`.

**The risk.** According to the runbook, names in the SDK and API can drift by version. It advises checking them against both the changelog and TypeDoc before a release goes out.

**What to do on each upgrade.** The runbook's step on cleanup and upgrade posture has three instructions:

- Revalidate all module constructors and their options, and do so on every upgrade.
- Keep compatibility shims when the name of a module or a type changes.
- Read the changelog one version at a time, beginning with the version currently deployed and ending with the target version.

**Short tests that are available.** The next step in the runbook is a set of quick probes. The client should start and bind to the ports expected of it. Webhook verification should succeed for the events the app subscribes to. Every active module should complete one API call and one event callback successfully. When the app uses User OAuth, its install and callback flow should work end-to-end.